**Can someone paste a complete Claude streaming snippet for Java? I only find fragments, and I need both the printed text and the finished message.**

Assuming `client` is your Anthropic Java SDK client and `params` is a `MessageCreateParams`, the whole pattern is this:

```java
MessageAccumulator accumulator = MessageAccumulator.create();
try (StreamResponse<RawMessageStreamEvent> streamResponse = client.messages().createStreaming(params)) {
    streamResponse.stream()
        .peek(accumulator::accumulate)
        .flatMap(event -> event.contentBlockDelta().stream())
        .flatMap(deltaEvent -> deltaEvent.delta().text().stream())
        .forEach(textDelta -> System.out.print(textDelta.text()));
}
Message message = accumulator.message();
```

`peek` hands each event to the `MessageAccumulator`, the helper that assembles the final `Message`. The two `flatMap` calls keep only the text deltas, and `forEach` prints them as they arrive. Be careful with the last line: `accumulator.message()` throws unless the stream was read to its end.